**Self-hosted Claude Code sessions still need inbound access from Anthropic**

Moving Claude Code sessions into a self-hosted environment is no reason to close the firewall to Anthropic. The repository picker and other hosted pre-session flows originate on Anthropic's side, and Code Review does as well. Cloning repositories and posting review comments from Anthropic infrastructure both depend on reaching your Git host. Keep Anthropic's outbound IP addresses allowlisted on the firewall in front of a self-hosted GitHub Enterprise Server (GHES) instance.